An agent's access under workload authorization grants (beta, self-hosted Claude Managed Agents) reaches beyond the agent itself. Whoever can start or message the agent's sessions uses that access. Each MCP server can use or pass on every token that it receives, and it can write one into a tool result, which joins the session history. List only MCP servers whose operator you trust.